A lead engineer at a property-management company is writing house rules for several Python tools that draft tenant notices with Claude. Each tool should show the notice while it is being written, and she wants one standard approach that teammates adopt without debate.

Anthropic recommends the `client.messages.stream()` helper in the Python SDK, so it makes the natural standard for streaming from the Claude API. It accumulates state while the response arrives, and it exposes `text_stream` for the pieces of text and `get_final_message()` for the finished message.

```python
with client.messages.stream(
    model="claude-opus-5-6",
    max_tokens=64000,
    messages=[{"role": "user", "content": "Draft a notice about elevator repairs"}]
) as stream:
    for text in stream.text_stream:
        print(text, end="", flush=True)
```

Her rules can allow one exception. `client.messages.create(..., stream=True)` fits a tool that needs only raw events and wants lower memory use, but it accumulates no final message.